A team lead has collected helper agents written by several colleagues, and each definition names its own model. She wants every helper that Claude Code starts to run on one model, whatever the definitions say.

In Claude Code these helpers are subagents, and version 2.1.257 added an environment variable for her purpose:

```
CLAUDE_CODE_SUBAGENT_MODEL_FORCE
```

It applies the model given in `CLAUDE_CODE_SUBAGENT_MODEL`, or the main model, to every subagent. It ignores two kinds of override: a model chosen per spawn, when a particular subagent is started, and a model written into an agent definition. She sets `CLAUDE_CODE_SUBAGENT_MODEL` to the model she wants and sets `CLAUDE_CODE_SUBAGENT_MODEL_FORCE` alongside it, and her colleagues' per-agent model choices no longer take effect.